An NCR (nonconformance report) that has not yet been approved stays out of the *open* count on the claude-for-manufacturing plugin's Quality Register page. It goes into a separate count labelled *awaiting approval*, and its row displays the draft state. The plugin's quality register record contract, in the GitHub repository anthropics/claude-plugins-official, ties this treatment to rows whose `status` field holds the value `awaiting_approval`.